A freelance developer named Hana has a client who wants meeting recordings handled automatically, and she isn't sure in what order to work through the design. She could start with permissions, with the choice of Zoom product, or with the schedule.

The plan-zoom-integration skill in the partner-built Zoom plugin for Claude (in Anthropic's knowledge-work-plugins repository) fixes an order in six steps:

1. Capture the target user flow and success criteria.
2. Choose the correct Zoom surface and supporting services.
3. Define auth requirements, scopes, and account assumptions.
4. Break implementation into phases.
5. Call out hard risks early.
6. End with the smallest deliverable that proves the architecture.

In Hana's case, the plan begins with what the client's users will do and how success is judged. The Zoom product choice and the auth details follow, and phases and risks come after those.